Archive Service Account is the Claude API endpoint that archives a service account. It is a `POST` request to the service account's own path with `/archive` appended, where `service_account_id` identifies the account to archive.

```
POST /v1/organizations/service_accounts/{service_account_id}/archive
```

The endpoint requires an OAuth access token with the `org:admin` scope, and it does not accept Admin API keys.